**Q: Halfway through a speed-up session with the claude-api skill, Claude offered to switch to something called `hillclimb`. Is that normal, and what else could it suggest?**

It is expected. `latency-optimize`, the claude-api skill's workflow for cutting time per completed task, can pass work to four related workflows: `build-eval`, `prompt-audit`, `hillclimb` and `preserved-thinking-migration`. The offer that you saw is one of those handovers. Accepting it has a limited meaning: your yes starts the other workflow and nothing more. That workflow's sign-offs and any billed runs still need their own approval from you. A budget that you named covers every run inside that amount and nothing beyond it.